**Incident review: a Claude Managed Agents pricing monitor that could not open its target site**

**Summary.** An agent was meant to read a vendor's public pages using `web_search` and `web_fetch`. Its environment used `limited` (deny-by-default) networking with one allowed host:

```json
{
  "networking": {
    "type": "limited",
    "allowed_hosts": ["example.com"]
  }
}
```

**What was observed.** Every `web_fetch` call for a URL on `www.example.com` gave the agent an error result. The `web_search` calls showed the same problem more quietly, since results from the vendor's `www` host were simply absent. Both outcomes are the defined behavior for a host that `allowed_hosts` does not match: fetch reports an error, and search omits the results.

**Why it was missed.** The team knew that the two web tools run on Anthropic's servers and concluded that the environment's network settings were irrelevant. Under `limited` networking, however, `allowed_hosts` binds these tools too.

**Root cause.** A bare hostname is an exact match, so `example.com` never covered `www.example.com`. The first proposed fix, replacing the entry with `*.example.com`, would have admitted all subdomains while dropping `example.com` itself.

**Resolution.** The vendor serves pages from both forms, so both entries were listed:

```json
{
  "networking": {
    "type": "limited",
    "allowed_hosts": ["example.com", "*.example.com"]
  }
}
```

The team also listed the site in each web tool's `allowed_domains`, since a job that needs the web names its sites in both places. That list, like the alternative `blocked_domains` for shutting some sites out, sits on the tool's `configs` entry in the agent toolset.

**Accepted consequence.** Hosts added for the web tools are open to the sandbox as well, so code in the container can now reach `example.com` and all of its subdomains.